**Organization rate limits and script calls**

A rate limit on your organization's sessions affects async tools in Claude Managed Agents (beta) by postponing work. When a script's call meets such a limit, the server retries the call later. The delay isn't confined to that call or to its script: the thread does nothing else until the retry happens.